**A reminder signed "[Practice Name]"**

Gareth, the office administrator at a physiotherapy practice, gets a call from a puzzled patient whose reminder said to ring "[phone number]". The practice's app has Claude write reminders through Claude Platform and sends them without review.

The brackets point to facts missing from the prompt. When a prompt omits something the reply needs, such as a practice name or phone number, Claude may leave a blank where it has no information. A dental reminder recorded in a Claude Academy tutorial contained both "[phone number]" and "[Practice Name]" for this reason. With nobody checking the reply, those blanks reach the user unfilled.

Gareth should ask the developer to put the practice's real name and number in the prompt as context, along with the fact that no one checks the message before it goes out.